**GetVersion and DeleteVersion in the Claude Skills API**

GetVersion fetches one version of a skill in the Claude Skills API, and DeleteVersion deletes one version. Each takes two path parameters, the skill's `skill_id` and the `version`.

```
GET    /v1/skills/{skill_id}/versions/{version}    GetVersion
DELETE /v1/skills/{skill_id}/versions/{version}    DeleteVersion
```

Like the rest of the Skills API, these endpoints are out of beta and need no beta header.